**What does the `messages.2.content.0` at the front of my async tool error mean? My second message looks fine.**

You're looking one message too early. Most async tool error messages from the Claude Messages API begin with the path of the block or field that caused the error, and the numbers count from zero. The path `messages.2.content.0` therefore points to the first content block of the third message. Here is an error with that prefix:

```text
messages.2.content.0: a `tool_result` can set `status: "running"`, or follow an earlier result of the same call, only when the call's tool is a custom tool that the request defines.
```

Open the third entry in `messages` and inspect its first block. Most of these messages carry a path, but not all do, so code that parses the prefix should handle its absence.